**Q: I'm adding two notes to my Claude agent loop: a "your next call is the last one" warning before my call cap, and a running elapsed-time clock. Do they go in the same spot?**

They can, if you send each one as a new message. The placements differ only in the in-message form, where the text rides inside an existing message. There, the last-call warning goes at the end of each of that turn's tool results, and the clock goes at the end of the newest user message. Neither note should be added by rewriting earlier content, which would stop the cached prefix from matching. Some models read harness text inside or straight after a tool result as a possible prompt injection, so check your model's migration guidance first.